**What the list price check covers**

The list price check runs when a Claude Managed Agents (beta) session is created with a budget, a hard cap on spend measured at public list rates. Since a budget can track only what the platform can price, the request gets a 400 error, stating that no list price is available for the model, if an unpriced model is used by:

- the session's agent,
- an agent in the `predefined_agents` list of `subagents` or `workflows`,
- the advisor in the agent's multiagent configuration.